**Our security reviewer asked which Admin API calls are "sensitive." What does Anthropic mean by that, and why are they treated differently?**

In a Claude Console organization, a sensitive action is an Admin API request that can do one of three things: change who has access, weaken the organization's protections, or move its data. Inviting a member, replacing the IP allowlist and activating External Storage are examples.

By default these requests must carry an access token with the `org:admin` scope, and no type of API key can send them unless an admin turns on an exception. The reasoning is about leaks: an access token is short-lived, so a stolen one does limited harm. One request, the one that sets `data_controls` for a single user profile, needs a different scope.